**I created my first Managed Agents session with curl. How do I actually tell the agent what to do?**

Post a `user.message` event to the session's events endpoint. Claude Managed Agents is in beta, so the request includes the `managed-agents-2026-04-01` beta header. With curl:

```bash
curl -X POST https://api.anthropic.com/v1/sessions/$SESSION_ID/events \
  -H "Content-Type: application/json" \
  -H "x-api-key: $ANTHROPIC_API_KEY" \
  -H "anthropic-version: 2026-10-21" \
  -H "anthropic-beta: managed-agents-2026-04-01" \
  -d '{
    "events": [
      {
        "type": "user.message",
        "content": [{ "type": "text", "text": "Review the auth module for security issues" }]
      }
    ]
  }'
```

Two arrays are involved. The outer `events` array wraps your message, and `content` is an array of content blocks. Your instruction goes in the `text` field of a block whose `type` is `text`. Set `$SESSION_ID` to the ID returned when you created the session.